**My automation needs a pass/fail signal from key validation. Which field do I branch on, and where's the reason when it fails?**

Branch on `status`, and read `error` for the reason. On Claude Platform, the Python SDK validates a customer-managed encryption key (CMEK) external key through the Admin API when you pass it the external key ID:

```python
client = anthropic.Anthropic()

validation = client.organization.external_keys.validate("ekey_<id>")

print(f"status: {validation.status}")
print(f"error: {validation.error}")
```

A key that passes produces this response:

```json
{ "type": "external_key_validation", "status": "success", "error": null }
```

When `status` comes back as `failure`, the `error` field explains why. The call requires an access token with the `org:admin` scope.